**`HTTPS_PROXY` in the MCP tunnel Compose services**

`HTTPS_PROXY` gives a Claude Enterprise MCP tunnel stack the address of your network's forward proxy, and it applies only where such a proxy exists. In `docker-compose.yaml`, it goes under `environment` for `tunnel-client`, which already has that key, and for `setup`, which needs the key added. Skip `setup` if you deleted that service to use your own server certificate. For `tunnel-client`:

```yaml
    environment:
      TUNNEL_ID: ${TUNNEL_ID:?}
      HTTPS_PROXY: http://proxy.example.corp:3128
```